If an organization's GitHub hostname ends in `.ghe.com`, its repositories aren't on self-hosted GitHub Enterprise Server (GHES). That hostname belongs to a distinct product, GitHub Enterprise Cloud with data residency. Pull requests there can still be reviewed by Claude, since both products are supported by Code Review for Claude Code, a Team and Enterprise plan feature that can't be used with zero data retention enabled.